A language-learning app generated practice dialogues in bulk with Claude, then left the output uncollected. The developer's cleanup script fetches results 29 days after a job finishes, and this time there was nothing to download.

The script counts from the wrong timestamp. With the Message Batches API, which processes Messages requests asynchronously, results stay downloadable for 29 days measured from `created_at`, the moment the batch was created. The `ended_at` time, when processing finished, does not start the clock. A batch that took most of a day to process has already used that part of its window. Once the 29 days pass, the results cannot be downloaded.

The fix is to compute the deadline from `created_at`, or to retrieve and store the dialogues as soon as processing ends.